# Incident review: a lost connection, a strict tool and a vanished message

**System.** An inventory agent written in C# runs `claude-sonnet-5-5` on the Claude API. It streams turns with `thread.SendStreaming(...)` on the SDK thread helper for message threads (beta), where the server holds the conversation and later turns send only new messages. One of its tools is a strict tool.

**Event 1.** A stream broke off partway through a response. The team expected an automatic retry, and none came. The helper does not retry a dropped stream. It keeps the blocks that finished plus any text received, and it sends the full conversation in a new create request on the next turn. Resending the interrupted turn takes an explicit `Send()` call with no messages (`send()` in Python, `send_message()` in Ruby).

**Event 2.** The kept part ended in tool calls, and the agent ran them. For a request with no strict tool and no JSON output format, that is correct: the calls get answered in the next message. This request had a strict tool, so the calls should not have been run. The right recovery was a new thread whose create request leaves out the partial response and ends with the agent's last message. The helper can keep that response, so when `thread.Params` ends with that `assistant` message, it has to be removed from `messages` first.

**Event 3.** Later, a call failed with an API error before any response started. The operator's instruction in that call never appeared in the conversation afterward. The helper drops the messages given to a call that fails this early.

**Fixes.**

1. After a dropped stream, check for a strict tool or a JSON output format before running any kept tool call.
2. Hold a copy of each call's messages, and pass them again if the call fails before a response starts.